`/claude-for-msft-365-install:setup` is the setup wizard of Anthropic's `claude-for-msft-365-install` plugin. When it runs, Claude walks an enterprise admin through configuring the Claude Office add-in to call the admin's own cloud. The steps include provisioning Vertex AI, Bedrock, Azure AI Foundry or an LLM gateway, obtaining admin consent, and generating one or more manifests. What comes out at the end is a customized `manifest.xml`, and the admin deploys that file through the M365 Admin Center.